**Q: Our onboarding runs a quick "test your connection" Claude call the moment linking finishes, and it sometimes gets refused. Should we make the customer approve again?**

Wait and resend first. In Claude Platform's Linked billing (beta), a new connection between the customer's Claude organization and your user profile can need about 10 seconds after the code exchange before it works. When your first customer-billed request is refused with `user_profile_billing_not_authorized` inside that window, send it again once the 10 seconds have passed. On `/v1/messages`, the code is in `error.details.error_code`. If the request is still refused after that, stop treating it as the startup delay and troubleshoot the error itself.